**From one scrolling list to grouped sections in the Claude Console**

One long scrolling list of pages is what the Claude Console sidebar used to show. Pages are now gathered under section headings such as Messages and Agents, so someone looking for a page starts from the section it belongs to. Anthropic's changelog describes this grouping as part of the Claude Console's new navigation and lists the account type for the change as API.